**Planning a migration from the Claude API to Amazon Bedrock for self-hosted Claude Managed Agents. I budgeted a day to rewrite model names in every agent. Realistic?**

You can likely drop that task. Agents name models by their Claude API IDs, such as `claude-opus-5-6`, and the server translates each ID for the inference provider, the service that receives its model calls. An agent definition therefore works unchanged under any provider that serves the model it names.

Spend the time on two checks instead. First, some tools and agent settings depend on the provider, so review feature support for Amazon Bedrock before you commit to it. Second, look for agents that use a model newer than your server's release, because such a model might need to be added to the server's settings.